"Probe SDK Preflight Readiness Gate", a use case in the Zoom plugin for Claude, gives three situations in which a preflight check with Zoom's Probe SDK fits. A preflight check here means testing devices, browser and network before a user joins or starts. The first situation is wanting to reduce failed joins and low-quality first-minute experiences. The second is needing a clear pass/warn/fail decision before launching Meeting SDK or Video SDK UX. The third is needing structured diagnostics for support workflows.